Admin or Billing: one of these roles is required of the person who approves a developer's app for Linked billing, the Claude API beta in which a customer's Claude organization pays for the app's usage. The role must be held in the organization being linked. Someone who is an Admin of one organization but holds neither role in a second can't approve the link for the second one.